**Teaching Claude Code specialist knowledge and repeatable procedures**

An API style guide that Claude should consult and a deployment checklist you run again and again have something in common: both are reusable content needed only some of the time. In Claude Code, the feature that carries this kind of domain expertise and repeatable workflow is Skills. Claude picks among them by matching the task against each description, so vague or overlapping descriptions can cause it to load the wrong one or miss a useful one. For a skill with side effects, use this setting so it runs only when you name it:

```yaml
disable-model-invocation: true
```